Prompting Claude Fable 5.2 is a Claude Platform guide that applies to both Claude Fable 5.2 and Claude Mythos 5.2. It offers prompt text and advice on effort, early stopping, approvals, code ownership, progress updates, subagents and built-up caution. Instructions and harnesses written for earlier models are covered too, along with reports and refusals. The guide also says in what order to apply its advice. Its URL is `https://platform.claude.com/docs/en/build-with-claude/prompt-engineering/prompting-claude-fable-5-2.md`.